Renewal risk moves from week to week, so a team may want Claude Cowork to rescore its 90-day book, refresh the shared artifact, and send a DM about newly red accounts before the Monday forecast call. A scheduled task handles this. Create one from Scheduled in the Cowork sidebar, or type `/schedule` in the prompt followed by the timing and the work, as in "/schedule Every Monday at 7am, rerun the renewal risk audit on the current 90-day book, refresh the artifact, and DM me any account that moved to red since last week."